**My team lead wants to know whether Claude Platform OAuth is generally available before we plan a launch around it. What should I tell her?**

Tell her it's in beta. Anthropic provides Claude Platform OAuth as a Beta Service, which means prerelease software. Two sets of terms cover it: your agreement with Anthropic (for example, the Commercial Terms of Service) and the Service Specific Terms.

Two warnings affect launch planning. The endpoints, the parameters and the behavior can all change while the beta lasts, so an integration that works today may need updates later. Anthropic also cautions that the service might not be suitable for production use.